**Q: I've never touched Zoom RTMS. What should I read first, and is there an SDK?**

The `zoom-rtms` skill in the partner-built Zoom plugin for Claude lays out a four-step path for people new to Zoom Realtime Media Streams (RTMS). It begins with Connection Architecture, which covers the two-phase WebSocket design. Second comes the SDK Quickstart, marked as recommended and as the fastest way to receive media. Third is Manual WebSocket, for full protocol control without the SDK. The last step, Media Types, covers audio, video, transcript, chat, and screen share. SDK references exist for two languages: JavaScript at https://zoom.github.io/rtms/js/ and Python at https://zoom.github.io/rtms/py/.